**What replaces `time.sleep(60)` before downloading outputs?**

*Confession: my Python script sleeps for a minute after each turn on our self-hosted Claude Managed Agents server and hopes that the files are there.*

Poll for `session.files_synced`, the preview event that your server sends after copying a turn's outputs. This checks every 5 seconds for up to 5 minutes:

```python
client = Anthropic()
session_id = os.environ["SESSION_ID"]
betas = ["managed-agents-2026-04-01", "self-hosted-files-2026-12-09"]
# The SDK has no type for session.files_synced
event_types: list = ["user.tool_result", "session.files_synced"]

for _ in range(60):
    events = client.beta.sessions.events.list(
        session_id, types=event_types, order="desc", limit=1, betas=betas
    )
    if events.data and events.data[0].type == "session.files_synced":
        print("Files synced")
        break
    time.sleep(5)
```

Point the client at your server first. Keep the limit of 60 tries, because the event never arrives if the turn changed no outputs.